Customers of a language-learning app in one region keep getting errors, although Anthropic's key check came back clean. Each region has its own Claude workspace, all share one encryption key, and the AWS key policy lists workspaces individually.

On the Claude API, a `success` status from `POST /v1/organizations/external_keys/{external_key_id}/validate` covers one workspace at most. The key management service (KMS) might still refuse Anthropic for other workspaces, and an AWS key policy that lists workspaces is a case where that happens. After an encryption key event from organization webhooks (beta), the developer checks them all:

1. List the organization's workspaces with `include_default=true`.
2. Keep those whose `external_key_id` is the ID of the customer-managed encryption key.
3. Send a Messages API request in each, using an API key that can act in that workspace.

A `cmek_key_disabled` or `cmek_key_network_blocked` error marks a workspace where the KMS refuses Anthropic.